**Q: If someone forgets the date on our MCP prompt, won't Claude Code just send Claude a message with a blank in it?**

No. When a person leaves out a required argument, Claude Code doesn't run the MCP prompt at all. It replies that the argument is missing and names it.

Suppose your server's prompt `book_team_meeting` takes an argument `day`, written in the MCP Python SDK as a parameter with no default value, which makes it required. A developer who enters this line without a date:

```plaintext
/mcp__rooms__book_team_meeting
```

gets a reply from Claude Code that the argument `day` is missing. Adding the date, as in `/mcp__rooms__book_team_meeting 2027-03-01`, lets the prompt run.